`client.beta.deployment_runs.list` in the Python SDK, spelled `client.beta.deploymentRuns.list` in TypeScript, corresponds to ListDeploymentRuns in Claude Managed Agents (beta). It lists the trigger-attempt records of one scheduled deployment, an agent run on a cron schedule. Over HTTP, the deployment is chosen with a query parameter:

```
GET /v1/deployment_runs?deployment_id=...
```

Results are paginated. Adding the filter `has_error=true` reduces them to the runs that failed.